`assertion`, the request field holding the OIDC JWT from your identity provider, has a size limit and a set of mandatory claims in Claude Platform's Workload Identity Federation. When sent to `POST /v1/oauth/token`, the JWT can be at most 16 KiB. It must include three claims: `sub`, `iat` and `exp`. Anthropic applies both constraints when it verifies the incoming JWT at exchange time, so a token over 16 KiB fails, as does one missing any of the three claims.